**Can I use the Claude desktop app for free, or is it only for paying customers? I'm on Linux, if that matters.**

You can use it on the Free plan. Claude Desktop, the app that brings Claude to your computer, is available on macOS, Windows, and Linux, with the Linux version in beta. What you can do in it depends on your plan. Chat works on every plan: Free, Pro, Max, Ultra, Team, and Enterprise. Claude Cowork, the feature for handing off complex, multi-step tasks through a visual interface, requires a paid plan, meaning Pro, Max, Ultra, Team, or Enterprise. A Free account can therefore chat with Claude in the desktop app but can't use Cowork.